A process with many steps, carried out by AI agents across distributed environments, can be given a defined order and defined conditions for when each task runs. This structured orchestration supports both centralized multi-agent systems, where a supervisor delegates, and decentralized ones, where agents collaborate as peers. In Anthropic's guide "Building Effective AI Agents", the name for this supporting layer is the agentic workflow.